**Q: My Claude Code session complained about an OAuth token refresh failing. Which command gets me signed back in, and does Remote Control need anything extra?**

Run `/login` inside Claude Code. The sign-in failure messages name that command directly: `OAuth token refresh failed — run /login to re-authenticate`, `JWT refresh failed: no OAuth token — run /login` and `OAuth token unavailable — run /login to restore Remote Control`.

Two messages ask for a second step. `Claude.ai login was rejected — run /login, then /remote-control` and `Signed out of Claude — run /login, then /remote-control` want both commands, in this order:

```
/login
/remote-control
```

All five messages are authentication errors in Claude Code.